**From an approved issue to a running agent**

Getting the Bedrock AgentCore Runtime in AWS `us-east-1` to begin work, in Anthropic's riv2025-long-horizon-coding-agent-demo (now archived), takes a chain that begins on GitHub. The runtime is invoked by the script `invoke_agent.py`, which the `agent-builder.yml` workflow uses. What sets that workflow off is a poll, scheduled by cron at 5-minute intervals, for issues carrying the 🚀 reaction that marks approval. The workflow doing the polling is `issue-poller.yml`.